When the same person shows up in several rows of a Claude Enterprise spend limit report, each row covers a different period, such as daily, weekly or monthly. To learn where a given row's limit came from, read its `source` field, the scope from which the limit was inherited. This one-row-per-(member, period) layout belongs to the Claude API endpoint List Effective Spend Limits, `GET /v1/organizations/spend_limits/effective`, which Claude Console organizations cannot use.